A developer runs an agent that works through a large codebase, upgrading dependencies over many tool calls. The loop is moving from Claude Haiku 4.5 to Claude Haiku 5.5, and the developer wants the model to have a stated allowance for the job. The current idea is to paste a homemade token count into each turn.

One change from Claude Haiku 4.5 is relevant here: context awareness tags aren't injected on Claude Haiku 5.5, so an agent design that counted on those tags being added needs another approach. The Claude API feature for this goal is task budgets, which give the model an explicit budget for an agentic loop. Task budgets are in beta. The developer can use a task budget for the dependency-upgrade loop in place of the homemade counter.